Someone maintaining a legal-research tool wants a quick look at twenty of the files uploaded to the Claude API. She runs a `list` call in the Anthropic CLI (`ant`) with `--limit 20`, and the terminal fills with far more than twenty entries.

Nothing is broken. List endpoints in `ant` auto-paginate, which means the CLI goes on requesting further pages from the server without being asked. The `--limit` flag only sets the server page size, so her command asked for pages of twenty and placed no ceiling on the total.

The flag that caps the overall result count is `--max-items N`. Replacing `--limit 20` with `--max-items 20` stops the listing at twenty results. When she does want the whole collection, she leaves the cap off and needs no paging loop of her own.